**My `--settings` file has a JSON typo, but its `sandbox` key only turns the sandbox off. Surely Claude Code will still start?**

No. Claude Code 2.1.323 changed start-up to stop when two conditions hold together: the file passed with `--settings` isn't valid JSON, and it contains a `sandbox` key. What the key says makes no difference, and the changelog states specifically that a `sandbox` key turning the sandbox off still triggers the stop. Since the rule depends on the file being invalid, correcting the JSON typo removes the condition that halts start-up.